The create-form skill is part of Form Creator, a Jotform plugin in the Claude marketplace. It creates a new form, survey, registration, RSVP, feedback or order form, or a quiz. The starting material can be a description, an uploaded file or a web page. The skill can also copy or import an existing form.